`client.beta.organization.spend_limits.increase_requests.list` is the Python SDK method that lists Claude Enterprise members' requests for a higher spend limit through the Spend Limits API. Passing `status=["pending"]` restricts the results to unresolved requests.

```python
client = anthropic.Anthropic()

increase_requests = client.beta.organization.spend_limits.increase_requests.list(
    status=["pending"], limit=100
)

for increase_request in increase_requests:
    print(f"{increase_request.id}: {increase_request.status}")
```

Every pending request identifies the requester in `actor.user_id` and includes a live `spend_summary`. That summary holds the current effective `amount` and the `period_to_date_spend`, so no extra lookup is needed before deciding.